Function names in a telecom provisioning console are machine-generated and highly regular: `get_router_data`, `get_fiber_data`, `get_customer_data`, and several hundred more. The developer would like the assistant, on `claude-opus-5-6`, to find related functions by matching that structure.

The regex variant of Claude Platform's tool search tool works that way. With it, Claude constructs regex patterns to search the tool catalog, written as Python `re.search()` patterns and not as natural language. A pattern like `"get_.*_data"` would match all three names above. Matching is case-insensitive, and a pattern can be at most 200 characters.

The developer enables it with this entry in the `tools` list:

```json
{
  "type": "tool_search_tool_regex_20251119",
  "name": "tool_search_tool_regex"
}
```

Claude writes the patterns itself. The developer supplies every tool definition and adds `defer_loading: true` to those that should load only on discovery. This variant is available on Claude 4.5 and later models.